# Choosing a Project for the Freeform Breakout

The Freeform ("Build Your Own") breakout in Anthropic's `agent-sdk-workshop` repository suits people who already have an agent use case in mind. It provides a blank canvas and the full component library. If you have such a use case, build it. If you are stuck, the workshop suggests five projects, and the table matches each one to an interest.

In the table, `knowledge`, `support`, `schedule`, `memory` and `code` are the names under which the workshop groups its tools, while `verifier` and `writer` are sub-agents.

| If you are interested in | Build | Suggested components |
|---|---|---|
| Customer research and CRM context | Sales ops agent | `knowledge` and `support` tools |
| Policy docs, interviews and candidates | HR or people-ops agent | `knowledge` for policy docs, `schedule` for interview coordination, `memory` for candidate history |
| Checking documents against policy | Compliance review agent | `knowledge` plus the `verifier` sub-agent |
| Turning changelogs into prose | Release notes writer | `code` tools to read changelogs, the `writer` sub-agent for polish |
| Answering employee questions | Internal help desk | A lighter version of customer-support |

A second way to choose is by the kind of component you want to practice with. Two of the suggestions name a sub-agent: the compliance review agent uses `verifier`, and the release notes writer uses `writer`. The sales ops and HR suggestions name no sub-agent. The HR agent lists the most components, with three. `knowledge` recurs most often, appearing in the sales ops, HR and compliance ideas.